Hannah, a staff accountant, cleaned out old ledger accounts last quarter. Now that Claude is helping her map crypto transactions, she wants the account list it works from to show only live accounts, arranged so she can scan it.

The `tres-erp-rule-suggestions` skill, part of the TRES Finance plugin for Claude Code, builds that list as `chart_of_accounts.txt` using this query through the tres-finance MCP server:

```graphql
query {
  integrationAccount(isDeleted: false, limit: 500) {
    totalCount
    results { name value type }
  }
}
```

The filter `isDeleted: false` leaves out deleted accounts, and each result carries a `name`, a `value` and a `type`. The skill tells Claude to start the file with a `CHART OF ACCOUNTS (N accounts):` header, group the accounts by type, and write each one on an indented line as `"<name>" (<value>)`.